**Remembering the state before an agent's edits in Python (Claude Agent SDK)**

Returning files to how they looked before a prompt ran requires an ID for that moment. With file checkpointing enabled, the ID is the UUID on the first user message in the stream, stored here as `checkpoint_id`:

```python
options = ClaudeAgentOptions(
    enable_file_checkpointing=True,
    permission_mode="acceptEdits",
    extra_args={"replay-user-messages": None},
)
checkpoint_id = None

async with ClaudeSDKClient(options) as client:
    await client.query("Refactor the authentication module")
    async for message in client.receive_response():
        if isinstance(message, UserMessage) and message.uuid and not checkpoint_id:
            checkpoint_id = message.uuid
```

The `not checkpoint_id` test stops later messages from overwriting the value. User messages carrying tool results aren't checkpoints.